**Q: Headers and retries in an anthropic-sdk-rust helper: what are the rules?**

The CLAUDE.md of Anthropic's anthropic-sdk-rust repository handles headers by what they hold. A header that holds a list is appended to and de-duplicated, not overwritten. A header that holds one value is replaced, not appended to, so that it is never sent twice.

For retries, a helper (hand-written public code built on the generated client) that has its own retry loop follows the client's rules. Statuses 408, 409, 429 and 5xx are retryable, the delays between attempts have jitter, and the delays are capped.